A developer at a company that sells an automated report-writing tool suspects that long generated answers drive most of the token volume. She wants a list of models sorted by how much text they produce.

The Usage and Cost Analytics API (beta) has a usage endpoint for this: `GET /v1/organizations/analytics/usage` returns token counts by type. Its `order_by` parameter picks the ranking metric and accepts five values: `total_tokens`, `output_tokens`, `uncached_input_tokens`, `requests`, or `time`. When the parameter is omitted, rows are ranked by `total_tokens`, so she sets it explicitly in the Python SDK:

```python
client = anthropic.Anthropic()

rows = client.beta.organization.analytics.usage.list(
    starting_at="2026-09-01T00:00:00Z",
    ending_at="2026-10-01T00:00:00Z",
    group_by=["model"],
    order_by="output_tokens",
)
```

Rows come back largest first. The SDK sends the required `anthropic-beta: analytics-usage-cost-2026-08-24` and `anthropic-version` headers for her.